**Scheduled tasks under the Claude Enterprise HIPAA configuration**

Scheduled tasks in Cowork and in the Code tab of Claude Desktop run on the member's computer. In a Claude Enterprise organization with the HIPAA configuration applied (the setting that brings local Claude Code and Cowork under Anthropic's Business Associate Agreement, or BAA), these tasks are available and covered, so members can use them to process protected health information (PHI). Scheduled tasks that run in the cloud are treated differently: they are not available at all while the configuration is applied.